**The `list_tools` method of a Python MCP client class**

`list_tools`, written on a custom Python MCP client class, returns every tool available from the Model Context Protocol (MCP) server. It accesses the session, which is the MCP Python SDK's connection to the server, awaits the session's built-in `list_tools` function, and hands back the `tools` field of the result. The return type is `list[types.Tool]`.

```python
async def list_tools(self) -> list[types.Tool]:
    result = await self.session().list_tools()
    return result.tools
```